An editor of a math club newsletter needs to trust any solution she prints, and she would accept a blank space over a confident error. The math-olympiad skill in Anthropic's claude-plugins-official repository is built around calibrated abstention: when Claude cannot solve a problem, it says "no confident solution" and reports partial results.

The skill optimizes conditional accuracy, meaning how often it is right when it says "solved," and does not optimize coverage. It tells Claude not to guess, and gives this format for an abstention:

```
**Verdict**: no confident solution

**What was tried**: [approaches]
**What WAS proven**: [any lemma or partial result that survived verification]
**Where it breaks**: [the unfixed hole]
```

After an abstention at the verify stage, the skill requires one deep-mode agent, a focused solver with unlimited time, to try before the abstention is written.